A data analyst has watched Claude Code produce a usage report, and she wonders what Claude actually looked at before writing its comments about her week.

The answer is the second step of the session-report skill in Anthropic's anthropics/claude-plugins-official repository. After the bundled analyzer, `analyze-sessions.mjs`, writes its JSON output to `/tmp/session-report.json`, the skill tells Claude to read that file and skim six sections: `overall`, `by_project`, `by_subagent_type`, `by_skill`, `cache_breaks` and `top_prompts`.

This reading happens before Claude copies the HTML template and writes any findings. The skill asks for commentary that cites actual project names, numbers and timestamps from the JSON, so the analyst can open `/tmp/session-report.json` herself and find the values behind the comments.